Olu is writing a thin HTTP wrapper for her agency's tooling. One method retires an agent's container of notes, and she wants its signature to expose the right header options with the right types.

The method wraps the Archive a Memory Store endpoint of the Claude API (beta), `POST /v1/memory_stores/{memory_store_id}/archive`. A memory store is a named container for agent memories. The endpoint lists three headers, all optional:

- `anthropic-version`, a string
- `anthropic-beta`, an array of AnthropicBeta values
- `anthropic-workspace-id`, a string

Olu models the first and third as optional strings and the second as an optional list. As a reference for values, example requests send `anthropic-version: 2026-10-21` and `anthropic-beta: agent-memory-2026-07-22`, and the request for Claude Platform on AWS sets `anthropic-workspace-id`. Her method's comment warns callers that archiving can't be undone.